**Decision guide: which Zoom Dashboards endpoint answers the question?**

The method and prefix need no decision. In the Zoom Accounts API, as listed by the Zoom plugin's Accounts reference, all 26 Dashboards operations use `GET` and begin with `/metrics`. The choice is the rest of the path.

**If the question concerns a meeting,** find it with `/metrics/meetings`, get its details from `/metrics/meetings/{meetingId}`, and list attendees with `/metrics/meetings/{meetingId}/participants`. Append `/qos` to that participants path to list QoS (quality of service) for participants, or `/{participantId}/qos` for one person. Append `/satisfaction` for post-meeting feedback (operation `participantFeedback`) and `/sharing` for sharing/recording details. For meeting quality scores, call `/metrics/quality`.

**If the question concerns Zoom Rooms,** the order of the path segments decides what comes back:

- The list of rooms comes from `/metrics/zoomrooms`, and details from `/metrics/zoomrooms/{zoomroomId}`.
- The top 25 issues of Zoom Rooms come from `/metrics/zoomrooms/issues`.
- The top 25 Zoom Rooms with issues come from `/metrics/issues/zoomrooms`.
- Issues by room ID come from `/metrics/issues/zoomrooms/{zoomroomId}`.

**If the question concerns the client,** `/metrics/client/feedback` lists Zoom meetings client feedback, and `/metrics/client/feedback/{feedbackId}` gets feedback by its ID. Client meeting satisfaction is listed at `/metrics/client/satisfaction`. Client versions are at `/metrics/client_versions`, which is written with an underscore rather than nested under `/client`.

**If the question concerns chat or ports,** `/metrics/chat` returns chat metrics and `/metrics/crc` returns CRC port usage.

Webinars have their own family of dashboard paths under `/metrics/webinars`.